**npm 12 and Claude Code: same install command as everyone else?**

*`npm --version` gives me 12-point-something. OK to proceed?*

Not with the standard steps. When `npm --version` in your shell prints a version that begins with `12`, skip the ordinary global install (`npm install -g @anthropic-ai/claude-code@latest`) and follow the procedure titled "Fix an npm 12 install" in the Claude Code docs. The number to look at is npm's own version, which is separate from the Node.js version that the package requires (18 or later). Reaching for `sudo` is not a workaround either: Claude Code updates itself by running npm without `sudo`, so an install that depends on it can't update automatically.